**We deliberately turned the sandbox off in one SSH host's Claude Code managed settings. Will users there get sandbox warnings forever?**

Not in Claude Desktop 20.24353.0 or later. For a host whose managed settings turn the sandbox off, the SSH session shows no sandbox message, and `/status` has no **Sandbox** row. The change stays visible to you, because your collector still receives the event with the `reason` `overridden`.

Set `parentSettingsBehavior` to `"merge"` in those same host settings. Without it, they replace your whole Claude Desktop policy, not just its sandbox part, and the session can still show the separate policy message.